Moving model calls over to Amazon Bedrock and looking into incidents in production are two jobs that a startup can hand to a plugin in its coding assistant, according to an entry in the Claude marketplace on claude.com. The entry presents both as things the plugin can do, next to scaffolding an architecture and migrating from other platforms. It belongs to the plugin named AWS Startup Advisor.